Reviewers at a language-tutoring startup want to know what a pull request will do to their live Claude agents before they approve it. So far, authors have been describing the expected changes by hand in the pull request text.

Because the agents are files managed by `ant apply`, the `ant` CLI command that syncs files to Claude API resources (version 1.30.0 or later), the pull request job can print the real plan:

```bash
ant apply --dry-run .
```

`--dry-run` prints the plan and exits. It applies nothing and does not write `claude-lock.json`, the lockfile that records resource IDs.

The output is informational only. The command exits 0 even when the plan is blocked, for example because someone edited an agent in the Claude Console. A passing check therefore doesn't show that the plan can be applied, and reviewers need to read the printed plan.